**`content` came back as `[]` with `end_turn` during an async tool call. I figured the history must mirror every response exactly, so I stored it. Right call?**

Leave it out of `messages`. With async tools on the Claude API, the response that ends Claude's turn can have no content blocks, and a loop that stores every response needs a check for that. No error will warn you: the API accepts the empty response followed by the late result, which is the delayed output of the call you answered as `running`. The risk is that Claude might then call `wait` and not report the result. When the result is ready, send it under the rules for a response that you leave out.